**Q: Can you give a concrete example of what Claude builds when someone is learning Bayesian reasoning and attaches hiring data?**

In the Claude Academy example, Claude Opus 5.5 made three things. The interactive lesson was a base rate explorer, a simulator for adjusting base rates, test accuracy and specificity while watching the ratio of true positives to false positives change. The workbook was a download named `signal-audit-workbook.xlsx`, built from the user's hiring data. Its three tabs covered the pipeline with base rates at each stage, a signal audit of which interview criteria predict success, and a decision framework for evaluating screening criteria. The last item was a one-page concept map linking base rate reasoning to related ideas such as the prosecutor's fallacy.